**`minimum`, `maximum`, `minLength` and `maxLength` in structured outputs**

`minimum`, `maximum`, `minLength` and `maxLength` are JSON Schema keywords that bound a number's value or a string's length. All four are examples of constraints unsupported by Claude structured outputs, the feature for responses that match a JSON schema. What happens to them depends on the SDK. Most helpers delete the keyword from the schema they send and add it to the field's description. The Java SDK leaves schemas untransformed, and its local schema validation, a check that needs no request, rejects such constraints.